A software agency ended its trial of a code-review plugin and made it `required` for the whole company. Oddly, the people who tested it first are the ones still on `available`.

The cause is a leftover group setting. In the Plugins API for Claude Enterprise, installation settings control who can use a plugin, and a group's setting does not stack on the organization-wide value. It replaces that value for the group's members. The pilot group still had `available`, so its members stayed there.

Closing a pilot takes two steps in order. Set the organization-wide value first. Then remove the group's setting, using the group's `rbac_group_` ID as `{target}` and a key with `write:plugins`:

```
DELETE /v1/organizations/plugins/{plugin_id}/installation_settings/{target}
```

With its own setting gone, the group follows the organization-wide value again.